**How to start using your own templates with Plus AI MCP**

Plus AI MCP is a Claude marketplace plugin for creating and editing PowerPoint presentations with Plus AI from within Claude. These steps cover setup and a first template-based request.

1. **Connect your Plus AI account.** This is how you get started after adding the plugin to Claude. Creating and editing presentations requires eligible account access, and both activities use your Plus AI credits.

2. **Supply your design materials.** You can upload custom PowerPoint templates and design references, and you can use example slides as well.

3. **Locate files you already have.** The plugin can find existing PowerPoint files in your Plus AI workspace and use them.

4. **Make a request in plain language.** The plugin's marketplace listing gives three sample requests:
   - "Use my PowerPoint template to create a presentation on the history of ChatGPT."
   - "Give me three design-forward versions of slide 3."
   - "Update this sales deck based on my call notes with ACME Corp."

   The first builds a new presentation on your template, the second asks for alternatives to a single slide, and the third revises an existing deck from notes.

5. **Preview where supported.** Slide preview works only in compatible Claude interfaces, so whether you see slides depends on the interface you are using.

6. **Keep later changes on template.** Plus AI MCP can apply updates to presentations using your templates, so a template serves for revisions as well as for first drafts.